# Why no server shows up in the picker

Tomasz, a data engineer, wants Claude to work directly on his team's development server. His company runs Claude Desktop on third-party (3P), and the environment picker in Code offers him no SSH host at all.

He is looking for SSH remote sessions, in which the Claude Code engine runs on a machine reached over SSH. On 3P they need Claude Desktop 1.40609.0 or later, and they stay off until hosts are allowed. The reason is the inference credential: enabling the feature sends it to the hosts that users connect to, unless the credential is one that stays on the device. While the feature is off, the picker lists no SSH host, and any attempt to connect to a saved host is refused.

Tomasz checks his app version and asks his administrator to add the server to `sshHostAllowlist` in the managed configuration.